**Q: Right after we pushed a new policy file, Claude Code won't launch on our developers' machines. Could the policy file really cause that?**

It can. Managed settings are the policy that an organization delivers to every machine running Claude Code, and one way to deliver them is a file called `managed-settings.json` placed at the platform's system path. If that file isn't valid JSON, Claude Code refuses to start and prints an error that names the file. Read the error, open the file it points to, and fix the JSON syntax.

This refusal applies to a file that fails to parse. A `managed-settings.json` that is valid JSON but holds one invalid entry behaves differently, because Claude Code keeps the rest of that file's policy.